A school district's data coordinator sends Claude a PDF with a bar chart of test scores: eight schools per year, each school in its own color. Some answers come back with the wrong numbers, although simpler charts gave her no trouble.

The Claude Cookbook recipe on charts, published March 3, 2024, with code that calls `claude-sonnet-5-5` through the Claude API, names this weakness. Claude occasionally struggles with charts that depend on many colors to convey information, such as grouped bar charts with many groups. Asking Claude to first identify the graph's colors using HEX codes, the hexadecimal notation for colors, can boost its accuracy. She adds that step to the text block that accompanies the PDF in her Python request:

```python
question_block = {
    "type": "text",
    "text": "First identify the colors in this graph using HEX codes. "
            "Then tell me which school scored highest in the final year.",
}
```